**Q: Go SDK, beta sessions. How do I see every resource on one session?**

Call `client.Beta.Sessions.Resources.List` and give it the session ID. In the Anthropic Go SDK (anthropic-sdk-go), this beta method takes a context, `sessionID`, and an `anthropic.BetaSessionResourceListParams` value, and it issues `GET /v1/sessions/{session_id}/resources`.

```go
page, err := client.Beta.Sessions.Resources.List(ctx, sessionID, anthropic.BetaSessionResourceListParams{})
if err != nil {
	return err
}
```

The value in `page` has the type `*pagination.PageCursor[anthropic.BetaManagedAgentsSessionResourceUnion]`, a cursor-paginated page. Pay attention to the element type when you declare variables or helper functions. Listed items are `BetaManagedAgentsSessionResourceUnion`, which differs from the `BetaManagedAgentsFileResource` type that `client.Beta.Sessions.Resources.Add` returns.